An AI able to truly understand code semantics, programming patterns and developer intent was the requirement that one code review company arrived at after experimenting with rule-based systems and basic machine learning models. Its search had begun with the view that traditional review tools were falling behind the velocity of modern development. The company was CodeRabbit, and Anthropic's case study recounts these steps as its path to Claude.